**A 2.5-hour introduction to Claude with a badge**

Thirteen lessons, one quiz, a completion badge, and about an afternoon's share of time at 2.5 hours: those figures describe the Claude Academy course that teaches how to use Claude at work, from a first conversation through projects, artifacts, skills, and connected tools. Anyone looking for that course by name will find it as Claude 101.